The Claude Customer Support Agent quickstart needs a Claude API key, and its README gives four steps for getting one. The developer visits console.anthropic.com, signs up or logs in to an account, clicks "Get API keys", and then copies the key and pastes it into the project's `.env.local` file. The key fills this line:

```
ANTHROPIC_API_KEY=your_anthropic_api_key
```